The subject claim, `sub`, of a GitHub Actions identity token encodes the repository and the trigger context, and its trailing segment depends on the event:

- Push to a branch: `repo:<owner>/<repo>:ref:refs/heads/<branch>`
- Pull-request run: `repo:<owner>/<repo>:pull_request`
- Environment-gated deployment: `repo:<owner>/<repo>:environment:<name>`

In Workload Identity Federation, where a workflow exchanges this token for a short-lived Anthropic access token, your Anthropic federation rule matches against `sub` to determine which workflow runs can authenticate to the Claude API.